In its summary of EU AI Act Article 5, the `/ai-inventory` skill of the ai-governance-legal plugin lists three prohibited practices involving biometrics or emotion. The first is real-time remote biometric ID in publicly accessible spaces for law enforcement, with narrow exceptions. The second is biometric categorization that infers race, political opinions, union membership, religious or philosophical beliefs, sex life or sexual orientation. The third is emotion recognition in the workplace or education, with medical and safety exceptions. These are summaries, not definitive text, and are tagged for verification against the current Act.